**Q: I assumed the Claude re-ranker in the Cookbook RAG guide returns a relevance score for each document. Is that what comes back?**

It returns positions rather than scores. In the recorded Level 3 run (summary indexing plus re-ranking) of the Claude Cookbook guide "Retrieval augmented generation", published July 2, 2024, the re-ranking step printed document indices separated by commas. The code then parsed that text into a list:

```
0,3,8
[0, 3, 8]
```

Spacing varied, and a reply such as `1, 5, 15` became `[1, 5, 15]`. The step usually picked three documents out of a first-pass pool holding at most 20 candidates. For one question the initial retrieval found a single candidate, and the result was just `[0]`. That run was recorded with Claude 3 Haiku for generation.